**Q: When Claude answers questions about documents I supply, my users ask where each claim came from. How can I let them check?**

A: Have Claude cite its sources. The Claude Cookbook includes a recipe titled "Citations", published by Anthropic in March 2024, that enables Claude to provide detailed source citations when it answers document-based questions. The purpose is verification: a reader can compare the answer with the cited source instead of taking it on trust. That matches your situation, where you provide the documents and your users want to trace a claim back to them. You'll find the recipe at platform.claude.com/cookbook, tagged with the Responses category and the RAG & Retrieval category.